`kubectl -n mcp-tunnel get pods` is the diagnostic to run when the pod wait times out while stopping an old Kubernetes install of a Claude Enterprise MCP tunnel marked "This is a beta tunnel". The wait is `kubectl wait --for=delete pod --timeout=330s`, which follows scaling the deployment to zero replicas. Check the listing for a stuck pod before running the stop commands again, and substitute the old install's own name if it isn't `mcp-tunnel`.

```bash
kubectl -n mcp-tunnel get pods
```